**Q: Do I need to hook anything up before trusting the case citations from the law-student plugin?**

The plugin advises connecting a research tool if you have one. At the end of setup, the cold-start-interview skill of the law-student plugin in Anthropic's claude-for-legal repository tells students to wire up a research connector, naming CourtListener, before their first IRAC practice or case brief that leans on citations. In Cowork, the place to do that is Settings → Connectors. Without a research connector, the plugin says it will flag every citation as unverified, and it asks you to cross-check those citations against your casebook or bar-prep service.